**Q: What were Sourcegraph's next plans for Claude, and which model did they mention?**

At the time of Anthropic's case study, Sourcegraph planned to integrate Claude for Work further across its teams and into its workflows. The code intelligence company also sought to explore new AI capabilities, strengthen its partnership with Anthropic, and keep its focus on open-source sustainability and community engagement. The model mentioned was Claude 3.5 Sonnet. Justin Dorfman, Sourcegraph's Open Source Community Manager, said, "we look forward to pushing the limits of Claude 3.5 Sonnet to deliver high-value action items for our product team. This will improve the chat-oriented programming experience for Sourcegraph customers."